**Q: Our GitHub organization has a Claude Approvals policy in `claude-config`, and some repos also have their own `.claude/approvals.yml`. When both cover the same file, which one is in charge?**

The organization's rule decides that through its `nested` key. Claude Approvals treats the organization policy, which is the `.claude/approvals.yml` file kept in the config repository, as the parent of every repository's root policy file. Because of that relationship, `nested` behaves as it does in any parent policy file.

It takes three values. With `overwrite`, the default, a repository rule that has a `verdict` and applies to a file replaces the organization's rule. Under `inherit`, a pull request must satisfy both. With `bypass`, an organization rule that has a `verdict` and applies to a file sets aside the repository's rules for that file.